**Timing a keep-alive while Claude waits for a result**

Your application is holding a wait call because a slow tool hasn't reported yet, and the cached prompt is close to expiring. To avoid losing it, take the request that produced the wait call and send it once more before the cache's lifetime runs out, this time with `max_tokens: 0`. The technique applies to async tools on the Claude Messages API, where the waiting happens on your side. It isn't universal, since certain kinds of request don't accept `max_tokens: 0`.